Teaching Claude to carry out a task in line with a team's own style and requirements can be done by writing instructions in natural language in a markdown file, along with files that Claude can consult when it needs them. Anthropic calls this a skill. Its data team used skills in the Slack analytics agent it built on Claude Tag, as described in an August 2026 article by Clement Peng and Lily Zhao.